`forceLoginOrgUUID` is one of the keys that a Claude Desktop MDM (mobile device management) profile can still set in an Enterprise Admin Console deployment, where Anthropic hosts the Claude Desktop 3P configuration. Apart from it, the profile should set only app-behavior keys. Administrators should confirm this on their devices before the first user signs in.